Claude Haiku 5.5 at `medium`, its default effort, gives up a few points of accuracy for a much lower cost. Anthropic measured 85% accuracy on GPQA Diamond, against 91% for Claude Opus 5.5 and 91% for Claude Sonnet 5.5. Its cost per correct answer was about a twentieth of Opus 5.5's and about a tenth of Sonnet 5.5's. On a Claude Managed Agents set of 79 tasks, also at `medium`, a single run passed 93% of attempts at about $0.011 USD per passed attempt.